**A prospect wants to link their organization during tomorrow's demo, but our Linked billing app isn't live. What will they see?**

*I forgot to list them anywhere and hoped I could open linking up for an hour.*

The approval page will refuse them, and if they go back to your app afterward, your app receives `access_denied`. You can't open linking temporarily: until a Linked billing app (a Claude Platform OAuth beta feature) is live, its **Who can link** setting reads **Test users only**, and the developer can't change it.

The way in is the app's **Test users** list in the Claude Console. Add the email address of the prospect's Claude account and save. Tell them beforehand that testing charges their organization real money and that they must set a monthly spend cap of $50 USD or less.